A translation service routes jobs to several Claude models, and its maintainer wants to know which ones can be tested at different token-spending settings. The technique is an effort comparison: one prompt is sent through the Claude API at each level of effort, which sets how many tokens Claude spends on a response.

Anthropic's effort-comparison example supports these models:

- Fable: `claude-fable-5-2`, `claude-fable-5-1`, `claude-fable-5`
- Mythos: `claude-mythos-5-2`, `claude-mythos-5-1`, `claude-mythos-5`, `claude-mythos-preview`
- Opus: `claude-opus-5-6`, `claude-opus-5-5`, `claude-opus-5`, `claude-opus-4-8`, `claude-opus-4-7`, `claude-opus-4-6`, `claude-opus-4-5-20251101`
- Sonnet: `claude-sonnet-5-6`, `claude-sonnet-5-5`, `claude-sonnet-5`, `claude-sonnet-4-6`
- Haiku: `claude-haiku-5-5`

Being on this list does not mean that a model has all five levels. Levels differ by model, so the maintainer removes any that a given model lacks.